**Q: How do I tell if IT is blocking my `~/.claude/skills/` plugin in Claude Code?**

Run `/status` inside a Claude Code session and read the `Setting sources` line. If `Enterprise managed settings` appears there, your organization manages Claude Code, and you should ask your administrator whether `strictPluginOnlyCustomization`, `strictKnownMarketplaces` or `blockedMarketplaces` applies to you. Each of the three can make Claude Code skip plugin folders in `~/.claude/skills/` or a project's `.claude/skills/` without showing an error.

If the line doesn't list it, look at other causes. A plugin in a repository's `.claude/skills/` also fails to load when you launch from a subdirectory or haven't trusted the folder.